Monitoring and mitigating cyber misuse is the reason Anthropic retains data from security professionals who receive adjusted safeguards on Claude. Legacy zero data retention (ZDR) remains possible for internal use if the organization had an exemption from data retention for Claude Fable or Claude Mythos models made available to it before December 15, 2026, and the account team is the contact for details. For all other enrollees, retention is a mandatory condition of the Cyber Verification Program (CVP).